**What declaring another JSON Schema dialect changes**

Declaring a dialect other than draft 2020-12 in a Model Context Protocol (MCP) tool's input schema removes one of Claude Code's two validation steps, not both. The rule on top-level property names (1 to 64 characters, limited to ASCII letters, digits, `_`, `.`, and `-`) is checked whatever the dialect. The step that gets skipped applies only when `$schema` is absent or names draft 2020-12, and it is the validation against the JSON Schema draft 2020-12 meta-schema.